While debugging a slow integration, Greta, a network administrator at a publishing house, noticed unfamiliar lines in outbound requests from a C# service that calls Claude. She wondered whether some middleware was adding them. They come from the Anthropic C# SDK itself. Version 10.0.1 (2025-11-18) began sending these request headers:

```
User-Agent
X-Stainless-Arch
X-Stainless-Lang
X-Stainless-OS
X-Stainless-Package-Version
X-Stainless-Runtime
X-Stainless-Runtime-Version
X-Stainless-Timeout
```

Version 12.0.0 (2025-12-10) listed one more addition, `x-stainless-retry-count`. Greta can check which SDK version the service references and compare it with these two releases. A service on 10.0.1 or later accounts for the eight headers above, and one on 12.0.0 or later also accounts for the retry-count header, so she can stop searching the proxy chain for their origin.